An IT administrator at a real estate firm is compiling a full inventory of what a new market data connection adds to her colleagues' AI assistant. She has grouped ten tool names into two families by prefix and needs to know which ones fall outside them.

The connection is Crunchbase MCP, Crunchbase's listing in the Claude marketplace, which brings private market data and predictive signals into AI tools and agents. It exposes 16 tools. Six begin with `cb_expert` and four begin with `cb_list`, which accounts for her ten. The other six are:

```
cb_entity_autocomplete
cb_entity_get
cb_search_query
cb_knowledge_center
cb_reference
cb_metering_get_state
```

Two of these share the `cb_entity` prefix, and the other four each stand alone. Adding these six names to the `cb_expert` and `cb_list` groups completes her inventory of the Crunchbase MCP tools.